**Q: We already have a Button implemented in code and a matching component in Figma. I believe the Figma plugin for Claude Code can link the two. Correct?**

Correct. The Figma plugin for Claude Code includes the `/code-connect-components` command, which establishes mappings between Figma components and their implementations in your codebase.

```
/code-connect-components
```

Your case closely matches an example prompt in the plugin's listing in the Claude plugin marketplace:

```
Connect my Button component to its Figma counterpart
```

The listing counts this capability among the plugin's key features, describing it as mapping Figma components to an existing codebase via Code Connect. Each mapping pairs a component in the design file with the code that implements it.